An integration that tries to make Claude pace its token spending can stumble for reasons unrelated to the prompt. The selected model may lack the feature, since support does not extend to all current Claude models. The request may not meet the streaming requirement. The amount may fall under the documented floor, in which case it gets rejected. These are the preconditions of task budgets, a beta capability of the Claude API, and model support is the one to check before writing any code.